**New to Claude Managed Agents. My session stopped with `budget_reached`, so I sent a message saying "continue" and got a 400. What can I send?**

At its budget cap, a session takes only settle events, meaning events that resolve work already in progress. There are four: `user.tool_confirmation`, `user.tool_result`, `user.custom_tool_result` and `user.interrupt`. A `user.message` starts new work, so it is refused, and the 400 names that list of accepted events. The same goes for anything else that would start new work. None of the events, accepted ones included, will resume the session. Work picks up again only when you change the budget's cap or remove the budget.